**Pulling per-customer token counts by API**

*Linked billing platform here. I need token usage per customer for an internal dashboard, without clicking through the Console. Which API?*

Use the Usage and Cost Analytics API and group the results by `user_profile_id`. In Anthropic's linked billing, you create one user profile for each customer organization that pays for its Claude usage through your app, so grouping on that field splits the data by customer. The usage endpoint is the one that returns tokens, while cost figures come from the separate cost endpoint. Keep in mind that both pieces are in beta: the Usage and Cost Analytics API and linked billing itself.